Claude Cowork's five-level adoption ladder is Anthropic's reply to the question it says it hears most often from new teams exploring the product: some version of "where do I even start?" Anthropic describes thinking of adoption as a ladder as the most useful answer it has found. The ladder runs from Level 0 to Level 4 and appears in the guide "Deploying Claude across your organization."